A farming cooperative is digitizing decades of crop bulletins for a Claude advisory tool. Its developer must estimate storage for the search vectors, and every test response so far contains long decimals such as -0.013131560757756233.

Those decimals are the default format of Voyage AI embeddings, numerical vectors of meaning from a third-party provider (Anthropic offers no embedding model). When the request leaves `output_dtype` unset, the type is `float`: each value is a 32-bit (4-byte) single-precision number. This format gives the highest precision and retrieval accuracy.

If the estimate is too large, quantization converts values to lower precision. Storage, memory and costs drop by 4x with 8-bit integers (`int8` or `uint8`) and by 32x with 1-bit binary values (`binary` or `ubinary`). The developer selects one through `output_dtype`, provided the chosen model supports it. The Atlas Embedding and Reranking API reference shows which models support each data type.